**Decision guide: does the NetDocuments plugin match the task in Claude?**

The Claude marketplace has a listing for a plugin called NetDocuments, found at claude.com/marketplace/plugins/netdocuments. The checks below compare a team's task with what that listing says.

**1. Are the documents kept in NetDocuments?**
This plugin is for material in a NetDocuments repository. Its listing says that users can securely access those documents, searching for them and retrieving them directly from Claude. A team whose files are stored in NetDocuments passes this first check.

**2. Is the task one that the listing names?**
Drafting a new document from the team's precedents is a named use. So is generating a playbook, and so is asking questions. Someone who wants Claude to prepare a fresh draft based on precedents held in NetDocuments is describing one of the plugin's stated purposes.

**3. How are the organization's rules treated?**
By the listing's account, questions, playbooks and drafts are all handled with full respect for two things: the organization's permissions and its governance policies.

**4. Which tools come with it?**
There are two. One is named `search` and the other is named `fetch`. A team that is cataloguing what the NetDocuments plugin provides in Claude can record those two tool names as the full set shown on its marketplace page.

When the answers fit, the listing's "Add to Claude" link, which opens in a new tab, is on the same page.